**Seeing both `cowork` and `cowork_remote` in Claude Compliance API results. Typo, legacy value, or a real difference?**

A real difference: the two `product_surface` values say where Cowork ran.

- `cowork` is Cowork in Claude Desktop on the user's machine. It is a local session, returned by `/v1/compliance/apps/sessions/local`.
- `cowork_remote` is Cowork in the cloud in Anthropic-managed environments. It is a remote session, returned by `/v1/compliance/apps/sessions/remote`.

Sessions started on claude.ai web or mobile count as `cowork_remote`, and so do cloud runs of Cowork scheduled tasks. Coverage is stable for both kinds. The endpoints are available only to Claude Enterprise organizations.